The intake-summary service at a dermatology group has a home-made safety net. Its organization has HIPAA readiness enabled on the Claude API, and the code drops a feature only when a `400` error like this one comes back:

```json
{
  "type": "error",
  "error": {
    "type": "invalid_request_error",
    "message": "The requested features are not available for HIPAA-configured organizations: code_execution."
  }
}
```

The error is real, and the fix is to remove the named features and retry. It is unreliable as a filter, though. In Anthropic's feature eligibility tables, "No" means a feature isn't eligible under that arrangement, and protected health information (PHI) must stay out of anything marked "No" for HIPAA. Unless the Details column says otherwise, the API can't be relied on to block such a feature. The browser use tool, for instance, is marked "No" for HIPAA, and requests that include it are not blocked. The developer has to check ratings before sending PHI.